`OLD` and `NEW` are shell variables that hold the container IDs of two tunnel clients during a connect token replacement on a Docker Compose install of a Claude Enterprise MCP tunnel. `OLD` captures the existing client, the middle command starts a second client that reads the newly stored token, and `NEW` captures that second client. Run the commands in the deployment directory, in one shell, with the tunnel below its tunnel client limit.

```bash
OLD=$(docker compose ps -aq tunnel-client)
docker compose up -d --no-deps --no-recreate --scale tunnel-client=2 tunnel-client
NEW=$(docker compose ps -aq tunnel-client | grep -v "$OLD")
```